**How to check a cookbook contribution's links against the link-review criteria**

The anthropics/claude-cookbooks repository on GitHub contains a command file, `.claude/commands/link-review.md`, described as "Review links in changed files for quality and security issues." It lists the checks that Claude is told to run on links in changed files. A contributor can walk through the same checks by hand in the order below.

1. Look for broken links. The command asks Claude to identify any link that might be broken or malformed.
2. Look for outdated links, meaning those that lead to deprecated resources or old documentation.
3. Consider security. No link should lead to a suspicious or potentially harmful site.
4. Apply the three best practices. Use HTTPS where possible, write internal links as relative paths, and choose stable, reputable sources for external links.

Those four steps are the command's "Link Quality Checks." A second group, headed "Specific Checks for Anthropic Content," adds four more.

5. Confirm that each link to Claude documentation points to the latest version.
6. Confirm that API documentation links are current.
7. Check that model documentation references current models and not deprecated ones.
8. Check that each GitHub link uses the correct repository path.

Steps 5 through 7 turn the general concern of step 2, old or deprecated material, into specific checks on Claude documentation, API documentation and model documentation. The HTTPS practice in step 4 carries the qualifier "where possible," while the practices for internal and external links are stated without one.